# Design note: durable state for an Access Transparency log verifier

**Context.** We are building a scheduled verifier for our organization's Access Transparency transparency log on Claude Platform. The log is a beta feature read through the Compliance API. This note decides what the verifier keeps between runs.

**Decision 1: persist the last verified checkpoint.** A checkpoint is a short text document giving the log's origin, its current size, and the root hash committing to every leaf (each leaf is one event). Anthropic issues one whenever the log grows. The checkpoints we retain are what protect us against a rewritten history: a consistency proof from the last one we saved shows that the history we had observed has only been extended. The checkpoint therefore goes in durable storage.

**Decision 2: fix the expected origin in configuration.** Our organization has a single log, with origin `axt.anthropic.com/<your organization UUID>`. It does not change while the organization exists. We derive it ourselves, using the UUID shown in the Claude Console, not a value from an API response.

**Decision 3: handle a list of keys.** A checkpoint is signed by one or more of the log's signing keys, and the verifier keys endpoint returns the public keys. During a planned rotation, the incoming key joins the list before it signs anything, and older keys remain listed. Two consequences follow for the design:

- A newly listed key that has not yet signed a checkpoint is normal during a planned rotation.
- Stored checkpoints continue to verify after such a rotation, so we do not discard them.

**Decision 4: tie signatures to the published key fingerprints.** A signature by a key listed among Anthropic's published key fingerprints proves that a checkpoint came from Anthropic's log. The verifier checks this for each checkpoint, in addition to the consistency proof, because the two checks establish different things.